# One session from sign-in to sign-out: Claude Code on a remote box behind the Claude apps gateway

A developer does most of her work on a remote development machine with no display. Her company routes Claude Code through a Claude apps gateway, a self-hosted service that holds the model provider's credential and signs developers in with corporate SSO.

**Signing in.** She opens an SSH session, starts Claude Code on the remote machine and types `/login`. The CLI gives her a verification link, which she opens in the browser on her laptop. The missing display is no obstacle, since the device flow keeps the polling CLI apart from the browser that approves.

**Making requests.** She once logged in with a claude.ai account. That earlier login no longer authenticates her model requests, and neither would an Anthropic profile: Claude Code uses the gateway token.

**Receiving policy.** When the CLI starts, it applies her gateway policy at the managed settings tier. An administrator edits the policy while her session is open, and the CLI picks the edit up at its next hourly poll. A change of the kind that applies only at the next launch would have waited until she started Claude Code again.

**An outage.** The gateway cannot be reached the next morning. Because she is signed in to it, Claude Code exits at startup with an error.

**Signing out.** When the project ends she runs `/logout`, which deletes the gateway credential from the remote machine. Her company runs the gateway server built into the `claude` binary, which advertises no `revocation_endpoint`, so the session ends on that machine only. Administrators who need sessions ended on the server side use JWT secret rotation.